**Troubleshooting: adding a workspace to a Claude API telemetry destination**

These entries cover the beta endpoint Add a Telemetry Destination Workspace, `POST /v1/organizations/telemetry_destinations/{destination_id}/workspaces/{workspace_id}`, which adds a workspace to the list that controls whose spans a telemetry destination receives.

*The request returns 400.* Look at the destination's `workspaces.type`. A destination of type `all` has no workspace list, and the API rejects additions to it with a 400. Retrying the call won't help. Update the destination's `workspaces` to change which workspaces it covers.

*One particular workspace can't be added.* Check whether that workspace is archived. An archived workspace that isn't on the list yet cannot be put on it.

*A long list won't take more entries.* Count the entries. The maximum for one destination's workspace list is 1,000 workspaces.

*Spans stopped arriving after a successful call.* The destination probably has an `exclude` list. Adding a workspace there stops its spans from going to the destination. Only under `include` does an addition start the flow of that workspace's spans. Confirm the list type before calling the endpoint, since the request itself is identical in both cases.

*The call succeeded but nothing appears different.* The workspace may have been on the list before the request. In that situation the endpoint makes no change and returns the entry that was already there.